Commands such as `/my-plugin:review` in Claude Code have two segments: the plugin's namespace and the skill's own name. For the file `my-plugin/skills/review/SKILL.md`, the second segment comes from the `review` directory. An author can change it to get `/my-plugin:fancy`, while the `my-plugin` prefix remains. Users may then type just `/fancy` too, provided no other command holds that name. The change is made by setting `name: fancy` in the plugin skill's frontmatter.